**Q: How does a plugin slash command start an agent?**

Name the agent in the command's prompt. According to the command-development skill of the plugin-dev plugin (anthropics/claude-plugins-official), a Claude Code plugin slash command can launch a plugin agent for complex tasks this way. Its example command begins:

```markdown
---
description: Deep code review
argument-hint: [file-path]
---

Initiate comprehensive review of @$1 using the code-reviewer agent.
```

Here `$1` is the first argument passed to the command, and `@` makes it a file reference. The skill states one requirement: the agent must exist in the `plugin/agents/` directory. It also states the mechanism, which is that Claude uses the Task tool to launch the agent.